**Q: Before I write any real code, can I just test downloading one of Claude's generated files from the terminal? A copy-paste command for the Compliance API would be great.**

A single curl command does it. Set `CLAUDE_GEN_FILE_ID` to the file's id and `ANTHROPIC_COMPLIANCE_API_KEY` to your Compliance API key, then run:

```bash
curl https://api.anthropic.com/v1/compliance/apps/chats/generated-files/$CLAUDE_GEN_FILE_ID/content \
    -H 'anthropic-version: 2026-10-21' \
    -H "Authorization: Bearer $ANTHROPIC_COMPLIANCE_API_KEY"
```

This issues a GET request and returns the binary content of a file that the assistant created via tool use in a Claude chat. To find an id, call `GET /v1/compliance/apps/chats/{claude_chat_id}/messages` and copy a value from `chat_messages[].generated_files[].id`. Paste it exactly as returned, since the id is an opaque string.